**Why some members' saved instructions are not returned**

A developer retrieving user preferences on Claude Platform may find that saved instructions are held back for certain members. This has been the expected behavior since January 5, 2027. The place where it happens is a beta endpoint, the user preferences endpoint that belongs to the Compliance API.